A developer adding cross-session notes to a travel-booking bot sends a first request and gets no itinerary back. The reply ends with a block asking to `view` the path `/memories`, and nothing further happens.

That is the expected behavior of Claude Platform's memory tool, available on all Claude 4 and later models. The tool is client-side, so Claude has only asked for an operation. The bot's code has to run it against storage that the application controls and answer with a `tool_result` block. The block's `tool_use_id` repeats the `id` from Claude's `tool_use` block:

```json
{
  "type": "tool_result",
  "tool_use_id": "toolu_01C4D5E6F7G8H9I0J1K2L3M4",
  "content": "Here're the files and directories up to 2 levels deep in /memories, excluding hidden items and node_modules:\n4.0K\t/memories"
}
```

Here the request's `id` was `toolu_01C4D5E6F7G8H9I0J1K2L3M4`. The application then sends the conversation back with this result, and Claude continues the task.